**Questions and Answers: Moving Beyond an Orchestrator**

These answers follow Anthropic's April 10, 2026 post "Multi-agent coordination patterns."

*When should a team move from orchestrator-subagent to agent teams?*
In orchestrator-subagent, a lead agent spawns a subagent for one bounded subtask. In agent teams, workers stay alive across many assignments. The deciding question is how long workers need to hold their context. A code review check runs its analysis, generates a report and returns within a single bounded invocation, so a subagent is enough. A teammate migrating a service builds familiarity with its dependency graph, test patterns and deployment configuration. Anthropic considers agent teams the better fit once subagents must retain state across invocations.

*What goes wrong when teammates share resources?*
Agent teams already struggle with the need for independence and with detecting completion, and shared resources make both worse. Teammates operating on one codebase, database or file system may edit the same file or introduce incompatible changes. The pattern requires careful task partitioning and mechanisms for resolving conflicts.

*What if teammates need to talk to each other?*
Shared state, where agents read and write a persistent store directly, makes that more natural.

*What is the harder failure mode of shared state?*
Anthropic names reactive loops, in which agents keep answering each other's writes and spend tokens without converging. The remedy is a first-class termination condition: a time budget, a convergence threshold such as no new findings for N cycles, or a designated agent that decides when the store holds a sufficient answer. Without that planning, systems tend to cycle indefinitely or stop arbitrarily when one agent's context fills.